Advise customers against disconnecting and reconnecting as a troubleshooting step while an edit to your live app awaits approval. In Linked billing, a Claude Platform OAuth beta feature, staying linked costs them nothing during that period: the link holds, billed requests succeed, and the saved edit is already visible to them before the review finishes. Once they drop the link, though, the only way back before Anthropic's approval is someone named on the **Test users** list.